Upgrading web search or web fetch to `_20260209` or later can break a Claude API request that still lists an older code execution tool, since the API rejects that combination. There are two ways out. One is to drop the `code_execution` tool if it was there only to support dynamic filtering of search results: the API sets up code execution for that on its own, in one container both web tools share. The other is to keep the tool and move it to `code_execution_20260120` or a later version.